**Q: Spend by project shows "Not in a project" and "No tag value." Difference? Also, some projects are missing entirely.**

In Claude's Spend by project report, part of the project tags beta on Claude Enterprise plans, "Not in a project" is spend that happened outside any project, including Claude Code sessions with no project set. "No tag value" is spend inside a project that had no value for the tag you grouped by.

A missing project may simply have had no usage in the dates you picked; it shows up once it's been used in that range. Also note that reporting starts when project tags became available to your organization, so earlier dates aren't the full history.